The `requestId` in a client-sent `notifications/cancelled` message is restricted by the Model Context Protocol (MCP) 2026-07-28 specification. A client's cancellation notification MUST only reference a request that meets two conditions: the client itself issued it earlier, and it is believed to still be in progress. The second condition concerns belief, since network latency can mean that processing finishes before the cancellation reaches the server.